# Case diary of an attestation that came and went

This diary follows one control through the daily Security posture check, which compares the endpoint's results with attestation activities that a SIEM stores from the Compliance API Activity Feed. The organization is past its first run.

**Discovery.** The response shows an `attestation`, and the SIEM holds nothing for the control: row 10 of the decision table. The job reads the feed again from `attested_at`, inclusive. Had an activity been stored, it would have started from the newest one.

**Fifteen days after `attested_at`.** Nothing arrived. The job builds a placeholder from the response entry, marks it as having no activity, keys it on the control and `attested_at`, and flags it. Later comparisons treat it as an `attested` activity at that time, with whichever value pairs with its `status`, if one does. Every run that shows the attestation refreshes its `status` and `state`.

**Monday.** The attestation is absent. That is one run.

**Tuesday.** Calls fail after retries, so the organization is not read. The count stays at one.

**Wednesday.** The entry is `not_evaluated`. Again the count neither rises nor resets.

**Thursday.** The attestation is absent for the second counted run, and the placeholder resolves. The two runs did not both show `descriptive`, and neither a newer stored activity nor an unresolved row 10 mismatch for the control explains the change. The resolution is therefore flagged for review.

**Friday.** The same attestation is back. The job reopens the existing placeholder and creates no second one.

**The following week.** An activity arrives whose `created_at` equals the placeholder's `attested_at`, and it replaces the placeholder.